**Do I need to fix my custom headers when moving the `anthropic` Python SDK from 0.x to 1.x? I set them in a few different places.**

Probably not. Version 1.x of the `anthropic` Python SDK changes how headers are combined: entries from `default_headers`, `extra_headers`, `with_options(default_headers=...)` and the `ANTHROPIC_CUSTOM_HEADERS` environment variable are now merged case-insensitively, so two spellings that differ only in capitalisation count as one header. Most code needs no edit for this. Two patterns do need attention. The first is a header name written in two casings where your code relied on both lines being sent; send one comma-joined value there. The second is a header value given as `bytes`, which now raises and has to be converted with `.decode()`.